**Honestly not sure I found every place our old Claude workspace key was pasted. How do I turn it off without risking an outage I can't undo?**

Disable it before you delete it. Once the replacement key is deployed, open the API keys page in the Claude Console (`platform.claude.com/keys/api-keys`) and disable the legacy workspace key. Confirm that requests still succeed, and delete the key only after that.

The order matters because **Disable** can be undone and **Delete** is permanent. If something you missed starts failing, **Re-enable** turns the old key back on while you fix it. There is one exception to check first: you can't re-enable a key while **Allow creating new API keys** is turned off.